Entering the same context again for each plugin can be avoided by anyone who runs the AI Governance plugin (`ai-governance-legal`) from Anthropic's claude-for-legal repository alongside other `-counsel` plugins. One block of the plugin's profile can be copied across instead. To find it, open `~/.claude/plugins/config/claude-for-legal/ai-governance-legal/CLAUDE.md` and look at the top, where convention places the block headed `## Company profile`.